Halfway through a supplier call, Claude's note-taker disappeared, and Chiara, the purchasing lead, insists she never turned it off. Her administrator wants to check whether a person or the service ended it.

The Compliance API activity feed (`GET /v1/compliance/activities`) records a `meeting_assistant_stopped` activity when the Claude Meetings assistant was stopped by a member or by the service. The `cause` field separates the two: it is absent when a member stopped the assistant from the app. When the service stopped it, `cause` is one of these:

- `asked_to_leave`: someone in the call asked it to leave.
- `participants_not_verified`: it found someone outside the organization or could not read the participant list.
- `service_ended`: the service's other reasons.
- `unspecified`: a reason that has no published value yet.

Any of these values on Chiara's record means the service did the stopping.